**Claude told me auto mode couldn't check a call because something changed its input. I'm not sure what changed it. How do I find the culprit and get moving again in Claude Code?**

The change came from a hook or a mod, and you have two ways forward.

The first is to stop the change. Run `/hooks` at the Claude Code prompt to look for a hook, and in a terminal session run `/plugin` to list the active mods. Turn off the hook or mod that changed this call or an earlier call in the same Claude response, or ask your administrator to turn it off.

The second is to switch to Manual mode and approve the call yourself.

Whichever you choose, finish by asking Claude to try the call again.